**Q: Which header lets me swap tools between turns on the Claude API and keep my prompt cache? Any model?**

The feature is called mid-conversation tool changes, and it entered beta on July 24, 2026. It let you add or remove tools between turns of a conversation while preserving the prompt cache. Include this beta header in your requests:

```
anthropic-beta: mid-conversation-tool-changes-2026-07-01
```

It wasn't offered on every model. The beta covered four: Claude Fable 5, Claude Mythos 5, Claude Opus 4.8 and Claude Opus 5. Don't read the release date from the header name, which ends in `2026-07-01`. Copy the string exactly as written.